A bicycle rental company answers rider questions with Claude, and its developer guesses the size of each request by dividing the character count by a fixed number. The guess drives a throttle and a daily budget, and it keeps drifting away from reality.

Token counting on Claude Platform replaces the guess. The `messages/count_tokens` method takes the message before it is sent to Claude and returns the total number of input tokens. With that figure in hand, the rental app can manage rate limits and costs proactively, choose which model should receive the request, and trim or extend a prompt to a specific length.

```python
client = anthropic.Anthropic()

response = client.messages.count_tokens(
    model="claude-opus-5-6",
    messages=[{"role": "user", "content": "How do I extend my rental?"}],
)
print(response.json())
```

This Python SDK call returns an `input_tokens` value. It is an estimate, and actual usage might differ by a small amount.